`skipApprovalsEnabled` is a boolean key of Claude Desktop on 3P (third-party mode), available since version 20.3155.0 and off by default. It allows the "Skip all approvals" mode, in which Claude uses tools, edits files and fetches web pages in tasks without asking for approval. This can put organizational data at risk. Two limits remain in the mode: blocked tools stay blocked, and tools that the administrator set to `ask` still ask. Code sessions do not use this key.